Vega's Claude-powered cyber defense platform produced several results across production deployments, according to the Claude customer case study on Vega. Customers reclaimed roughly 67% of analyst time and completed investigations up to 44 times faster. They also paid up to 82% less for data than with ingestion into a legacy security information and event management (SIEM) platform. One Fortune 500 insurer cut its mean time to triage from 25 minutes to under 3.